A controller at a small architecture firm opens a new internal report and sees that one employee's Claude spending cap reads $50,000. She remembers approving $500 and calls the developer who built the report.

The report misreads the unit. In responses from the Claude API's List Spend Limits endpoint (`GET /v1/organizations/spend_limits`), `amount` is a non-negative integer written as a decimal string, in the minor unit of `currency`. The `currency` field is the ISO 4217 code of the organization's billing currency. For USD the minor unit is cents, so "50000" is $500.00:

```json
{
  "amount": "50000",
  "currency": "USD"
}
```

The fix is to parse the string as an integer and, for USD, divide by 100 before display, after handling `null`, which means no numeric cap at that scope. The endpoint is in beta and requires the `anthropic-beta` value `spend-limit-reads-2026-09-26`.